A `read:analytics` key is the credential that a Claude Enterprise organization presents to the Usage and Cost Analytics API (beta), whose endpoints are `/v1/organizations/analytics/usage` and `/v1/organizations/analytics/cost`. Claude Console organizations authenticate another way and have two choices: an Admin API key, which begins with `sk-ant-admin`, or an OAuth token with the `org:admin` scope.